**Q: Connected our authorization server in Claude Tag, messaged @Claude directly to try it, got a 403 "request blocked". Is my server misconfigured?**

Look at how the reason begins. If Claude reports HTTP 403 with a reason starting `request blocked: federated connections work only in agent sessions`, the cause is where you tested: the request came from a personal session, such as a direct message with `@Claude`.

Test again from a new thread in a Slack channel where the federated connection applies, with a small read:

```text
@Claude call GET /openapi.json on https://api.example.com and tell me what the API offers.
```

Afterwards, check your authorization server's logs for the JWT bearer grant and your API's logs for a request carrying the access token it issued.